**Q: I figured the quietest way to test our new Claude Tag authorization server connection was to DM `@Claude`, so I wouldn't clutter a channel. It failed. Is the connection broken?**

Not necessarily, because a direct message can't test it. Federated connections in Claude Tag, authorization server connections among them, work only in agent sessions, such as a Slack channel. A direct message with `@Claude` is a personal session, which runs under your own account, so the connection isn't available there. Claude may report HTTP 403 with a reason beginning `request blocked: federated connections work only in agent sessions`. Run the test again from a new thread in a Slack channel where the connection applies.